During onboarding season, an advisor sometimes has only a client's email address, sometimes an ID number and sometimes just a name. She also wants to invite new people to Flourish and see who has yet to respond, and she would like to know whether Claude has tools for each of those.

The Flourish MCP Server, listed as Flourish Financial in the Claude marketplace, covers both needs. Three of its tools search for users, each named for a different lookup: `flourish_search_users_by_email`, `flourish_search_users_by_id` and `flourish_search_users_by_name`. Two others concern invitations: `flourish_invite_user` and `flourish_get_pending_invitations`. Going by the names, she would pick the search tool matching whichever detail she holds, use the first invitation tool to invite someone and use the second for invitations still pending. Managing invitations is one of the activities the listing names for advisors.